The manual tool-use loop, in which your own code handles tool calls, tool results and conversation management, is how the Rust SDK for the Claude API works with tools. Rust has no tool runner, the beta helper offered in the Python, TypeScript, C#, Go, Java, PHP and Ruby SDKs. Tool error handling in Rust therefore belongs in that hand-written loop.